**Q: New to this. My prompt asks Claude for JSON, and I want my Python evaluation script to tell me automatically whether each reply is real JSON. How do I do that?**

Write a syntax validator, a small function that tries to parse the reply and turns the result into a score. This is part of code-based grading, where a program checks the format and syntax of Claude's output. For JSON, call `json.loads(text.strip())` inside a `try` block:

```python
import json

def validate_json(text):
    try:
        json.loads(text.strip())
        return 10
    except json.JSONDecodeError:
        return 0
```

When the text parses, `validate_json` returns 10. When `json.loads` raises `json.JSONDecodeError`, the syntax is invalid and the function returns 0. The score covers syntax only, so use a model grader to judge whether the JSON matches the task.